`for this session` replaces `for this page` in the retention overrides 503 when it comes from the Compliance API local session retrieve or messages endpoint. It means a retention or data-handling setting for that session could not be evaluated yet. Skip the session ID, carry on with the remainder of the export, and try the session again on a later run. Begin that later messages walk without `page`, because messages page cursors expire 24 hours after the walk's first page.